**Changing a permission rule while Claude is working**

Suppose Claude is partway through a long task in Claude Code and you decide a command should be blocked. There is no need to wait for the turn to end: run `/permissions`, add the rule, and it governs the very next tool call Claude makes in that turn. Removing a rule takes effect just as soon. This holds from v2.1.234 on, whereas earlier versions queued `/permissions` until the turn was over.